**Questions and answers about Claude Tag Bundle repositories**

A Claude Tag Bundle grants Claude write access or read-only access to GitHub repositories. The Claude API's beta organization endpoints read that access with Get Bundle Repositories and replace it with Update Bundle Repositories.

**Why might some access be missing from a read?**
A call to `GET /v1/organizations/claude_tag/bundles/{bundle_id}/repositories` lists the repositories with write or read-only access under their current names, but it is not a full inventory. Access to a personal account's repositories is not returned. Neither is access that Claude's GitHub App cannot use now.

**Does an update delete the access that a read leaves out?**
In general it does not. A call to `POST /v1/organizations/claude_tag/bundles/{bundle_id}/repositories` leaves such access as it is.

**Is there a case where that unreturned access is removed?**
There is one. When an update adds `owner/*`, it removes access to a repository that Claude's GitHub App no longer reaches in that GitHub organization.

**Can any repository be added to a list?**
A condition applies to additions: if the write list or read-only list does not already hold an entry, that entry must be available to the organization.

**What happens when a Bundle's repositories are updated twice?**
Of two updates, the later one wins.